**We have Allow local MCP servers off in the Enterprise Admin Console. A plugin that our managed settings enable ships a local MCP server, and it won't start in Claude Code. What does it need?**

It needs a `serverCommand` entry. While **Allow local MCP servers** is off, a local server from a plugin that the computer's managed settings turn on starts only with such an entry in an `allowedMcpServers` list. Put the entry in the computer's list, or in your console JSON's list if you have one.

A related case is a server defined in `managed-mcp.json`. If its command or arguments contain `${VAR}`, it needs an entry in that same list.